**Q: Our production lives in Relativity. My understanding is that the litigation-legal `/chronology` skill can pull from it by custodian if we have a connector. Right?**

Yes. The `/chronology` skill in Anthropic's litigation-legal plugin, which builds a dated timeline of events from matter documents, names four eDiscovery platforms: Everlaw, Relativity, DISCO and Aurora. When a connector to one of them is available, the skill pulls documents by custodian and date range. The condition matters, because the pull depends on that connector. Without one, the user provides an export from the platform, and the skill builds the chronology from the exported material instead.